An associate on a sell-side team has a revised financial model, a folder layout to build, and a buyer who should get access for a limited time. He would rather state these jobs in ordinary sentences than click through menus.

The Papermark plugin for Claude supports this. According to its Claude marketplace listing, users can work in natural language to create data room structures, upload documents and new versions, search across files, and generate secure share links. A data room is Papermark's secure workspace for deal documents. The share links can carry expiration dates, NDAs (non-disclosure agreements) and dynamic watermarks.

With Papermark connected to Claude, the associate can ask for the folder structure, ask to upload the revised model as a new version, and request a link for the buyer with an expiration date and a dynamic watermark.